While on call, Kenji inspects a host that runs his company's remote coding tasks. He sees one process that has been up for a long time and two Claude Code processes beneath it, and he wonders whether something was launched twice by mistake.

This is how Claude Code self-hosted environments work (public beta on Team and Enterprise plans, off by default). The long-lived parent is the runner, the process his team deployed. A runner registers with the environment, which is a named group of runners, receives a runner token, and then polls for sessions.

The two children are sessions. A session is one Claude Code task, started from claude.ai, the mobile app, or another Anthropic surface such as a scheduled task or an agent. The runner spawns a child Claude Code process for each, so two children mean two tasks in progress.